While a Claude Managed Agents (beta) scheduled deployment sits paused, it can still be tried out: a session can be created right away, with the cron schedule left suppressed. This suits checking a configuration before relying on the schedule. The attempt is recorded as a run with `trigger_context.type: "manual"` and sends no `deployment_run.*` webhooks. The operation is the manual run, `client.beta.deployments.run(id)` in the SDK, or over HTTP:

```bash
curl -fsSL -X POST "https://api.anthropic.com/v1/deployments/$DEPLOYMENT_ID/run" \
  -H "x-api-key: $ANTHROPIC_API_KEY" \
  -H "anthropic-version: 2026-10-21" \
  -H "anthropic-beta: managed-agents-2026-04-01"
```